Three friends who each run a small business try the same bookkeeping app, which can charge its Claude usage to the customer's own account. One has a Claude Max subscription, one gets Claude through Bedrock, and one has a Claude Console organization that pays through the Azure marketplace. None of them can connect.

The app is offering linked billing, a beta feature that requires a Claude Console organization billed directly by Anthropic. Three groups are excluded:

- Organizations that get Claude through a cloud provider, such as Bedrock, Vertex AI, or Foundry.
- Claude subscription plans: Pro, Max, Ultra, Team, and Enterprise.
- Claude Console organizations that pay through the AWS, Google Cloud, or Azure marketplace.

Each friend falls into one group. A person who has no Claude Console organization yet can create one for free while linking, then add credits before the app makes requests.